# Deciding Whether to Build an MCP Client or an MCP Server

The Model Context Protocol (MCP) has two sides. An MCP server provides capabilities such as tools, and an MCP client connects to a server and communicates with it. In real-world projects, a developer typically implements one of these sides, not both, so an early planning question is which one the goal calls for.

| Your goal | What to build |
|---|---|
| Distribute a service to other developers | An MCP server |
| Connect to third-party MCP servers that already exist | An MCP client |

**You have a service to share.** Suppose your team runs a service and wants developers outside the team to use it. Distribution to other developers is the reason to build an MCP server.

**You want to use what others have published.** Suppose you are writing an application and the capabilities you need are already offered by third-party MCP servers. Your job is the MCP client that connects to them.

**You saw an example that builds both.** The command-line chatbot in the Claude Academy course "Claude with Amazon Bedrock" contains an MCP client and an MCP server in a single codebase. That arrangement is purely educational: with both halves in one place, a learner can see how clients and servers interact. It is not the typical shape of a real-world project, where the work usually falls on one side only.

A quick test is to ask who is on the other end of the connection. If other developers will consume your service, write the server. If existing third-party servers supply what you need, write the client.